Saying hello to `claude-opus-5-6` from a terminal, inside one particular workspace, takes four flags on the Claude Platform `ant` CLI: the workspace ID, the model, the token limit and the message. Naming the workspace this way is needed when the API key is a personal or service account key scoped to the organization and `ANTHROPIC_WORKSPACE_ID` isn't set. The subcommand that takes these flags is `ant messages create`:

```bash
ant messages create --workspace-id wrkspc_01... --model claude-opus-5-6 --max-tokens 1024 --message '{role: user, content: "Hello, Claude"}'
```